A Go microservice for a food-delivery app translates restaurant menus with Claude on Amazon Bedrock. Its maintainers are replacing their AWS keys with a single access token and need to know where that token plugs into the client.

A bearer token authenticates with Bedrock in place of AWS credentials. In Anthropic's Go SDK it goes into an `aws.Config`, whose `BearerAuthTokenProvider` field receives `bedrock.NewStaticBearerTokenProvider(...)` and whose `Region` field names the region. The config reaches the client through `bedrock.WithConfig`:

```go
import (
	"github.com/anthropics/anthropic-sdk-go"
	"github.com/anthropics/anthropic-sdk-go/bedrock"
	"github.com/aws/aws-sdk-go-v2/aws"
)
// ...
	cfg := aws.Config{
		Region:                  "us-west-2",
		BearerAuthTokenProvider: bedrock.NewStaticBearerTokenProvider("your-bearer-token"),
	}
	client := anthropic.NewClient(
		bedrock.WithConfig(cfg),
	)
```

The `aws` package comes from the AWS SDK for Go, while `bedrock` belongs to the Anthropic SDK. Requests to the `bedrock-runtime` endpoint then use `client.Messages.New`. For models numbered 4.6 or lower, such as `us.anthropic.claude-opus-4-6-v1`, the service needs the last major SDK version before API version `2026-10-21`.